**Pre-launch checklist for code that writes to Claude Managed Agents memory**

Tick each item before shipping a service that creates a memory store (the container that persists across sessions) and maintains memories (the text documents inside it). These endpoints are in beta under `anthropic-beta: agent-memory-2026-07-22`.

- [ ] **The store request uses the right fields.** CreateMemoryStore, `POST /v1/memory_stores`, is given `name`, `description` and `metadata`.

- [ ] **An occupied path is handled.** `memories.create` does not overwrite. When a memory already sits at the requested `path`, the response is `409` `memory_path_conflict_error`. Confirm that the code reads `conflicting_memory_id` from the error and switches to UpdateMemory with that ID instead of repeating the create.

- [ ] **Edits start from real content.** Before revising a memory, the service needs its text. GetMemory (SDK `retrieve`) uses `view` `"full"` by default. If the text comes from a list endpoint, check which `view` is sent: the choices are `"basic"` and `"full"`, and the setting controls whether `content` is populated.

- [ ] **Overwrites are guarded where that matters.** UpdateMemory accepts an optional guard on the expected content:

```json
{"precondition": {"type": "content_sha256", "content_sha256": "..."}}
```

- [ ] **A failed guard has its own branch.** A hash that does not match produces `409` `memory_precondition_failed_error`, which is a different case from the path conflict despite the shared status code.

- [ ] **Each hash goes under the right name.** Search the code for `precondition` and verify that it appears only on update calls. Create calls accept none, and delete calls use the optional `expected_content_sha256`.